Halfway through a task, a marketing analyst asks Claude Code to pull campaign numbers from an outside service. The service wants her to log in before it answers, and she wonders how she is supposed to supply that login in the middle of Claude's work.

Claude Code handles this moment with a sign-in prompt. Version 2.1.349, released on December 16, 2026, added a prompt that appears when an MCP server or a claude.ai connector asks for authentication during a tool call. A tool call is the step in which Claude uses one of the service's tools, such as fetching her numbers. The prompt covers both kinds of connection, so it applies whether her service is attached as an MCP server or as a claude.ai connector.

When the prompt shows up, she signs in through it. If she doubts her version, `claude --version` prints it.